**`spendLimits.effective.list` (Anthropic TypeScript SDK, beta)**

`client.beta.organization.spendLimits.effective.list({ ...params })` lists effective spend limits for an organization. The call goes out as GET /v1/organizations/spend_limits/effective, and the Anthropic TypeScript SDK types the result as `BetaSpendSummariesPageCursor`. `effective` is a sub-resource of the beta `spendLimits` resource, and `list` is its one method. The return type differs from that of `spendLimits.list`, which is `BetaSpendLimitsPageCursor`.

```ts
client.beta.organization.spendLimits.effective.list({ ...params })
// GET /v1/organizations/spend_limits/effective -> BetaSpendSummariesPageCursor
```